From a terminal, a developer can get schema-following JSON from Claude by writing the request in YAML:

```bash
ant messages create <<'YAML'
model: claude-opus-5-6
max_tokens: 1024
messages:
  - role: user
    content: John Smith is interested in our Enterprise plan and wants a demo.
output_config:
  format:
    type: json_schema
    schema:
      type: object
      properties:
        name: {type: string}
        plan_interest: {type: string}
        demo_requested: {type: boolean}
      required: [name, plan_interest, demo_requested]
      additionalProperties: false
YAML
```

Beside `model`, `max_tokens`, and `messages`, the body nests `format` under `output_config`, sets its `type` to `json_schema`, and supplies the `schema`. The heredoc feeds this YAML to `ant messages create`, which is how the `ant` CLI requests JSON outputs.